Choir rehearsals repeat weekly and involve many singers, and a volunteer building a rehearsal planner has been cramming all of it into one comma-separated string for Claude to fill. On the Claude API, a tool's `input_schema`, the JSON Schema describing its arguments, can hold nested objects, arrays and optional fields. This `create_calendar_event` definition in Python fits the planner:

```python
tool = {
    "name": "create_calendar_event",
    "description": "Create a calendar event with attendees and optional recurrence.",
    "input_schema": {
        "type": "object",
        "properties": {
            "title": {"type": "string"},
            "start": {"type": "string", "format": "date-time"},
            "end": {"type": "string", "format": "date-time"},
            "attendees": {
                "type": "array",
                "items": {"type": "string", "format": "email"},
            },
            "recurrence": {
                "type": "object",
                "properties": {
                    "frequency": {"enum": ["daily", "weekly", "monthly"]},
                    "count": {"type": "integer", "minimum": 1},
                },
            },
        },
        "required": ["title", "start", "end"],
    },
}
```

Singers go in the `attendees` array, and repetition goes in the nested `recurrence` object. Only `title`, `start` and `end` are required, so a one-off concert can omit both optional fields.